**The OAuth client secret in Claude's custom connector dialog**

The OAuth client secret is optional in the dialog that customers use to add a remote MCP server to Claude as a custom connector. A customer needs to provide one only if the server's authorization server requires confidential-client authentication. For developers building a remote MCP server for Claude, the guidance that follows is to require a client secret only for confidential clients.